**Fresh install of self-hosted Claude Managed Agents, and the server won't take my environment variable credential. Did I miss a download?**

You have everything you need, but one component is still switched off. The release archive already includes `cma-egress`, the egress gateway. It is a proxy that stands between your sandboxes and the internet, and it puts a credential's real secret into outgoing requests so that the sandbox holds only a placeholder. The gateway is off by default, and your server accepts environment variable credentials only while it is on. Turn it on in your Docker Compose stack or on Kubernetes, then create the credential again. Plan the host list first, because sandboxes then reach the internet only through the gateway, and it connects only to hosts in `egress.allowed_hostnames`.